Dark, Light, and System are the three choices that the Claude app gives for its color mode. A person who wants dark mode picks Dark, and a person who wants light mode picks Light. All three are options of a single setting named Theme, found under Settings > Appearance (the older Settings layout puts it under Settings > General).